Marisol imports hand-painted tiles and keeps her accounts in Zoho Books. She is about to close the month with Claude and wonders where it can find her country, her currency and the month her financial year begins without her typing them out.

One connector call holds all three. The month-end-prep skill in Anthropic's small-business plugin includes a Zoho Books reconciliation reference, which says that `get_organization` returns these fields:

```
country_code
currency_code
fiscal_year_start_month
```

They belong to the organisation record, one of the things the Zoho Books connector does hold. The same call does a second job: every Zoho Books call takes an `organization_id`, which can be obtained once from `list_organizations` or from `get_organization` and then reused. Choosing `get_organization` brings the locale fields along with the ID.